**Our gateway allowlists headers and drops request fields it doesn't recognize. Is there anything it has to let through for self-hosted Claude Managed Agents?**

Yes, two things in Claude API requests: the `anthropic-beta` header and the `thinking.block_binding` request field. Together they let models keep their earlier thinking. Forward the header whole, without trimming it.

Make this change on the gateway before you restart your self-hosted Claude Managed Agents servers with the new provider settings. It matters especially if you use the `anthropic-messages` gateway format and plan to set `inference.thinking_binding` to `true`, because turns can fail when that setting is on and the gateway doesn't forward both.